Append-only describes how a Messages API conversation should grow on Claude Haiku 5.5 when the code sends thinking blocks, the content blocks that hold the model's reasoning, back to the API. New turns go at the end, while `system`, `tools`, and earlier `messages` stay as they were between requests. A companion rule covers accounts: a stored conversation, along with its thinking blocks, should be replayed through the account that produced it. Code that replays saved conversations through a different account needs to change during migration.